A developer who wants each traced Claude request connected to the application's users has a partner platform described for that purpose. The Claude API and the Anthropic SDK record Messages API requests, tool uses and Managed Agents sessions as OpenTelemetry (OTel) traces and can send them to platforms that accept the OpenTelemetry Protocol (OTLP). Among Anthropic's tracing partners, the one whose description is about traces tied to users is Mixpanel.